Feature flag management, AgentControl and metrics are the three areas covered by one plugin in the Claude plugin marketplace. It delivers them in two forms, agent skills and MCP servers, so a developer can ask Claude to create a flag, update an agent's config or set up a metric for an experiment. That plugin is listed under the name LaunchDarkly.